**Cleanup script and generated files**

*Question:* I'm writing a cleanup script on the Compliance API. Since I can fetch any generated file by its ID, I assume I can delete any of them by ID too. Correct?

*Answer:* That assumption fails for one ID form. Through the Claude Compliance API, a generated file whose ID looks like `claude_gen_file_...` cannot be deleted on its own. The generated-file endpoints (`/v1/compliance/apps/chats/generated-files/*`) will accept that ID for content or metadata, and the file endpoints (`/v1/compliance/apps/chats/files/*`) reject it with a 400 `invalid_request_error`.

A chat message's `generated_files` array can also hold IDs of the form `claude_file_...`, which have their own deletion steps. Have the script check the prefix and skip individual deletes for `claude_gen_file_...` IDs.